`requires_action` is the `stop_reason.type` that keeps a Claude Managed Agents streaming loop running through a `session.status_idle` event. It means that the session is waiting on the client, so there is more to read. An idle event with any other stop reason type ends a loop that handles custom tools. In TypeScript, a label lets the `break` leave the loop and not just the `switch`:

```typescript
const stream = await client.beta.sessions.events.stream(session.id);
loop: for await (const event of stream) {
  switch (event.type) {
    case "session.status_idle":
      if (event.stop_reason.type !== "requires_action") {
        break loop;
      }
      break;
  }
}
```